`mcp_server_url`, `secret_name`, `token_endpoint` and `client_id` are the structural fields of a vault credential in Claude Managed Agents (beta). A vault credential is a stored login for a third-party service, and these four fields are locked once it has been created. To change any of them, archive the credential and create a new one. Archiving purges the secret payload and frees the credential key (`mcp_server_url` or `secret_name`) for a replacement credential.